**Branch instructions in a forked Claude conversation**

A branch instruction tells Claude what one fork of a conversation should do differently. On Claude API models with preserved thinking, it has two valid homes: the first new user message of the branch, or a `role: "system"` message placed after that user message. The shared history ahead of it goes out unchanged. A conversation whose history is different can't take over the existing thinking at all, so begin that one from a summary.